Roughly 1,200 rendered words fill the 3-page cap on a teacher's differentiation plan for a social studies lesson. Cuts follow an order. Tier section prose and the overview are trimmed first, ahead of the closing parts known as Flexible Grouping, Why this works and Next Steps. Two items cannot be removed to save space at all, namely "Why this works (1)" and "Why this works (2)." These limits apply to the document identified as `id: teacher_plan` in Anthropic's `k12-lesson-differentiation` skill.